Local Code sessions in Claude Desktop on 3P get a connection check before they start, provided the OS or PAC (proxy auto-configuration) answer is a direct connection. If the inference endpoint accepts a connection and the proxy that the app remembered from earlier doesn't, the app skips that proxy. The check does not run for a session that a corporate launcher starts.